**Who actually stops a denied call?**

Kwame writes the backend for a freight broker's agent, with his own loop that executes tools such as rebooking a shipment. He has turned on server-side screening and assumes that a rejected call will never reach his code.

That assumption is unsafe. With auto mode for custom tools in Claude Managed Agents (the `auto` permission policy, in beta as of December 9, 2026), the server judges each call, but the developer's app still runs the tool. The app therefore has to check `evaluated_permission` on each `agent.custom_tool_use` event before doing anything else:

| `evaluated_permission` | What the app does |
|---|---|
| `allow` | Run the call |
| `ask` | Ask for approval |
| `deny` | Skip the call |

The tool runners and environment workers in the latest SDKs make this check automatically. Kwame's loop is handwritten, so he adds the check himself.